**Q: Which PayPal number goes against the QuickBooks deposit, and how close is close enough?**

Use the net payout, meaning the amount left after PayPal's fee. The month-end-prep skill in Anthropic's small-business plugin tells Claude to take it from the PayPal settlement report as `transaction_info.transaction_amount.value` minus `transaction_info.fee_amount.value`, and to compare that figure to the QuickBooks bank deposit. If the delta after the fee adjustment is under USD 0.50, Claude is to mark the item RECONCILED. The skill uses the net figure because QuickBooks often records the deposit after fees, while PayPal's transaction report shows the gross sale amount.